Before a planned cluster upgrade, a developer at a real-estate listings site is asked a simple question: does our Google Kubernetes Engine (GKE) cluster still hold sandbox objects in the old format? She would like an answer from the cluster itself.

For self-hosted Claude Managed Agents, the old format is the Agent Sandbox add-on's `v1alpha1` API, which GKE's automatic upgrades replace with `v1beta1`. Print the stored versions of four custom resource definitions:

```bash
kubectl get crd sandboxes.agents.x-k8s.io -o jsonpath='{.status.storedVersions}'
kubectl get crd sandboxclaims.extensions.agents.x-k8s.io -o jsonpath='{.status.storedVersions}'
kubectl get crd sandboxtemplates.extensions.agents.x-k8s.io -o jsonpath='{.status.storedVersions}'
kubectl get crd sandboxwarmpools.extensions.agents.x-k8s.io -o jsonpath='{.status.storedVersions}'
```

The last three names end in `.extensions.agents.x-k8s.io`, unlike the first. If the output shows `v1alpha1`, the sandboxes need migrating. A clean result covers only the cluster, so she also checks each install of the sandbox chart.